**Q: My keep-alive HTTPS connections through srt-proxy close a few seconds after the last response comes back. Why so fast?**

That is the idle rule for tunnels in `srt-proxy`, the standalone HTTP proxy of Anthropic's Sandbox Runtime. It applies to a tunnel (a TLS-terminated CONNECT) that has no request on it and nothing queued for its client. Such a tunnel is closed 6 seconds after its last response, which is `Keep-Alive: timeout=5` plus 1 second. The same rule has a second deadline counted from the start of TLS: an idle tunnel is closed 10 seconds after its ClientHello, the client's opening handshake message. Both values are fixed in `srt-proxy`.